**Q: My understanding is that the internal-comms newsletter should link recent, widely noticed documents, such as a new quarterly plan. Correct?**

Correct. The company newsletter guide in the internal-comms skill of Anthropic's anthropics/skills repository says that Claude can link new docs published in the last week or two that got a lot of attention. It then describes what kind of documents these should be: things like company-wide vision docs, plans for the upcoming quarter or half, and material authored by critical executives. A plan for the upcoming quarter fits that description, provided it was published in the last week or two and drew a lot of attention.